**After `query()` threw on an error result, is my conversation gone? I'd hate to make the user start over. (Agent SDK, TypeScript)**

The conversation can continue. In a streaming-input session, the `for await` loop over `query()` throws when the last response ends in an error result, right after it yields that result. To keep talking with Claude, start a new `query()` call that resumes the session.

In practice, wrap the original loop in `try`/`catch` so that the exception is handled, then make the resuming call afterward. You need this step only after the throw. While your prompt generator still has messages to send, an error result for an earlier response doesn't throw.